A property management platform launched a new lease-renewal agent last week and retired an old maintenance-ticket prototype. Automated session review has been running on its self-hosted Claude Managed Agents server for months. The developer wants to update the list of covered agents and is about to switch the whole thing off and set it up again.

Risk detection, the self-hosted Claude Managed Agents feature that reviews agents' recent sessions for risks, has a direct control for this. In the console on the server, the developer opens **Risk detection**, clicks **More actions** (the ⋯ button), and then clicks **Select agents**. There the developer can include the lease-renewal agent and leave out the prototype. The selection made when risk detection was first turned on is only a starting point and can be changed this way afterward.